Marisol is building a talking recipe helper in Python. Her first version sent everything received so far to the speech service whenever a period arrived, so half-finished phrases were read aloud.

The Claude Cookbook notebook "Low latency voice assistant with ElevenLabs" (published November 24, 2025) handles this with sentence-by-sentence streaming. Text streamed from `claude-haiku-5-5` collects in a buffer. When punctuation appears, the buffer is split, and every piece except the last goes to ElevenLabs text-to-speech as a complete sentence. The last piece stays in the buffer for the next round.

```python
sentence_pattern = re.compile(r"[.!?]+")
sentence_buffer = ""
for text in stream.text_stream:
    sentence_buffer += text
    if sentence_pattern.search(sentence_buffer):
        sentences = sentence_pattern.split(sentence_buffer)
        for i in range(len(sentences) - 1):
            complete_sentence = sentences[i].strip()
            if complete_sentence:
                ...  # send to ElevenLabs text-to-speech
        sentence_buffer = sentences[-1]
```

Here `stream` comes from `anthropic_client.messages.stream(...)`. Because each sentence is synthesized separately, the audio can sound disconnected.